**How a plugin hook finds its files, the project, and its options**

A hook script that ships in a Claude Code plugin often needs the location of bundled files, a persistent data folder, the project root, or a value the user saved for a plugin option. Claude Code exports all of these to the hook process, as `CLAUDE_PLUGIN_ROOT`, `CLAUDE_PLUGIN_DATA`, `CLAUDE_PROJECT_DIR`, and `CLAUDE_PLUGIN_OPTION_<KEY>` respectively. The paths can also be placed directly in the hook definition, because the `${...}` form of a path variable is substituted at any position in `command` or `args`.